A teacher built a grading calculator as an artifact in a chat last term and still opens it weekly, though she hasn't written in the chat since. She is about to clear inactive chats to free disk space in Claude Desktop on third-party (3P) and assumes that anything in use is safe.

In the **Storage** window, the app's tool for freeing disk space, that assumption fails. In Claude Desktop 20.10192.0 or later, the window deletes a chat's artifacts even if they're still in use, which automatic deletion of idle sessions doesn't do. One exception applies in Claude Desktop 20.3155.0 or later: an artifact that another chat, a task, or a Code session has also changed stays, as when the user deletes the chat.

Only that one chat ever changed her calculator, so it would be deleted, with no undo. The window skips pinned sessions, so she pins the chat first.